A sales engineer demoing the assistant-ui × Claude Managed Agents quickstart spends several minutes answering questions while a `bash` command waits for approval. When he finally clicks Allow, the result reads:

```
Tool execution was interrupted by a crash. Please retry.
```

The quickstart's setup guide calls this expected. The approval gate waits indefinitely, but the sandbox that runs commands does not stay hot forever, so the first execution after a long-parked approval can fail this way. The tool result carries the error, the quickstart's analyst agent says "let me retry that" and re-issues the command behind a second, fresh gate, and the warm sandbox runs it.

The UI shows the failed attempt in red above the retry. The guide calls that the honest transcript, says not to paper over it, and suggests showing it to demo audiences as the recovery path working.